**"Do we follow all of these steps?"**

No, a customer who holds their own Google Cloud Storage bucket carries out only the part that happens in Google Cloud. They use the Terraform file and commands received from the organization that they are a customer of, and they report failures to that same organization, which also takes care of the other steps. This is how the Cloud Storage setup steps are split for a customer's bucket in Enterprise Frontier Safeguards (EFS) on Claude Platform.